# Troubleshooting a Ruby MCP weather server

These entries cover two problems in a Model Context Protocol (MCP) weather server written with the Ruby MCP SDK against the National Weather Service (NWS) API.

## An older client does not accept the alerts tool's output schema

**Cause.** The output schema, which declares the shape of the tool's structured result, has an array at its top level. A client speaking protocol version 2025-11-25 or earlier accepts only an object in that position.

**Fix.** Wrap the list. Give the schema a single required property, `alerts`, of type `array`, described as "Active alerts, empty if there are none". Each item is an object with five required strings: `event`, `area`, `severity`, `description` and `instructions`. Return the data under the same key:

```ruby
MCP::Tool::Response.new(
  [{ type: "text", text: text }],
  structured_content: { alerts: alerts }
)
```

## The forecast tool fails for very precise coordinates

**Cause.** A forecast takes two requests. The tool first asks `/points/{latitude},{longitude}` for the URL stored at `properties.forecast`, and then it requests that URL. NWS answers with a redirect when a coordinate has more than 4 decimal places, and the example's request helper, `make_nws_request`, gives back `nil` for anything other than a success:

```ruby
return unless response.is_a?(Net::HTTPSuccess)
```

Without a forecast URL, the tool stops at "Unable to fetch forecast data for this location."

**Fix.** Round both coordinates while building the first URL:

```ruby
NWS_API_BASE = "https://api.weather.gov"

# inside call
points_data = make_nws_request(format("%s/points/%.4f,%.4f", NWS_API_BASE, latitude, longitude))
forecast_url = points_data.dig("properties", "forecast") if points_data.is_a?(Hash)
```